**Q: I inherited a codebase that calls the Claude API, and I need to add prompt caching. What's a sensible procedure?**

Work through five steps, whether you're adding caching or improving what exists:

1. **Trace prompt assembly.** Find where `system`, `tools` and `messages` are constructed, and identify every input that flows into them.
2. **Classify each input by stability:** never changes, per session, per turn or per request.
3. **Check that rendered order matches stability order.** Stable content must come before volatile content, because caching is a prefix match.
4. **Place breakpoints at stability boundaries.** A breakpoint is a block marked with `cache_control`.
5. **Audit for silent invalidators**, the small byte differences, such as a timestamp or a reordered JSON key, that break the cache.

Markers arrive only at step four, after the ordering has been verified.